**Q: I assumed a single all-hands demo would cover training for our Claude rollout. Is that what's recommended?**

The recommendation goes further than one session. For structured training during a Claude rollout, Claude Academy advises admins to sequence three formats: kickoff sessions, role-specific workshops, and office hours. That sequence applies to each cohort you onboard, meaning each group of users you bring onto Claude. If you onboard people in several waves, plan a kickoff, workshops tailored to roles, and office hours for every wave. The step appears as "Run structured training" on Claude Academy's "Set up and govern Claude" page, with a link for planning the training.